A real-estate listing tool tags its Claude API calls per agency and is now adding Amazon Bedrock as a second route. After an engineer put the agency's ID into every Bedrock request body, some calls began returning 400 errors.

The ID is a user profile ID (`uprof_`), which attributes requests to an end customer. On Amazon Bedrock it is sent as a top-level `user_profile_id` body field instead of the `anthropic-user-profile-id` header. Only certain models and endpoints take the field, and elsewhere it can return a 400, so the tool should add it only where it is accepted.

Bedrock has no `/v1/user_profiles` endpoints. Profiles are created in a Claude API organization, or one on Claude Platform on AWS, with the AWS account linked before IDs are sent. A successful Bedrock response doesn't confirm that the ID matches a profile.